For weeks Dev has fixed bugs in his school's booking website the same way: paste a file into a chat assistant, read the suggested code, copy it back into his editor, run the site, then paste the new error message into the chat. Each fix takes a dozen round trips.

What he is missing is agentic coding, a workflow in which the AI reads files, runs commands and makes changes autonomously while the person watches, redirects it or steps away. A chat-based assistant only responds with text that the person must apply.

Claude Code is agentic because it has tools that let it act rather than just advise. Dev can describe the bug to Claude Code, let it open the files and run the commands itself, and step in to redirect it when he wants a different approach.